A release manager named Olumide let Claude look after a pull request for two days, handling failed checks and reviewer notes. Now the team is freezing the branch for a final manual review, and he needs Claude to quit pushing changes to it.

What has been running is auto-fix, the Claude Code cloud feature that watches a pull request and responds to CI failures and review comments. Olumide can end the monitoring in either of two ways.

The first uses the interface: he opens the session at claude.ai/code, finds the pull request in the **Changes** card, opens the pull request's **⋯** menu, and turns off **Auto-fix**.

The second is conversational: he tells Claude in the session to stop watching the PR. Either route stops Claude from monitoring that pull request.